**Briefing: empty and filled nested attributes in `anthropic_beta_claude_tag_slack_workspaces`**

The schema of this data source, part of the Anthropic Terraform provider in public beta, contains many nested attributes, and some of them list nothing inside. Anyone writing expressions against `items` needs to know which ones have a field to reference.

**Nested attributes with no fields**

- The four reply modes under `items.settings.reply_mode` are empty. A reply mode describes how Claude takes part in a channel, and the schemas for `always_awake`, `automatic`, `mention_only` and `thread` list no attributes.
- Two settings levels are empty as well. The `sources` attribute reports which level a setting's value comes from, and under both `items.sources.enabled` and `items.sources.environment_id` the levels `default` and `slack_default` have no attributes of their own.

**Nested attributes with fields under `items.sources.enabled`**

- `slack_parent_channel` holds one string, `slack_channel_id`. Although the name does not mention a parent, the value is the parent channel's identifier, and it starts with `slch_`.
- `slack_channel` holds a string of the same name and prefix, which identifies the channel itself.
- `slack_workspace` holds `slack_workspace_id`, which starts with `slws_`.
- `slack_grid_channel` goes one step deeper, into a `slack` attribute with `channel_id` and `workspace_id`.

All of these attributes are read-only. A reference such as `sources.enabled.slack_parent_channel.slack_channel_id` follows the schema, while a path that continues past `sources.enabled.default` or `settings.reply_mode.thread` has no listed attribute to reach.